Turning thinking off, or giving it a manual token budget, doesn't work on Claude Fable 5.2 or Claude Mythos 5.2. Sending `thinking: {type: "disabled"}` returns a 400 error, and so does manual extended thinking, written `thinking: {type: "enabled", budget_tokens: N}`. These models decide for themselves when and how much to think, a behavior called adaptive thinking, which stays on for every request and is unchanged from Claude Fable 5.1. The control a developer has over depth of thinking is the effort parameter.